**Updating a session's tools**

A session tools update in Claude Managed Agents (beta) tightens a session that already exists. Two conditions apply. The session must be in the `idle` state, and the update replaces the whole `tools` array (`Tools` in the C# and Go SDKs), so it has to carry every entry the session should retain. This operation is separate from an agent update, which reaches only new sessions and leaves existing ones as they were.